# How to roll out one plugin through claude.ai and Claude Code managed settings

Follow these steps on a Team or Enterprise plan when your organization's plugin must reach people in claude.ai chat and Cowork as well as developers whose Claude Code sessions don't sync from a claude.ai account.

1. **Make the repository a marketplace.** Put the plugin in a Git repository and add a `.claude-plugin/marketplace.json` file that lists it. This one repository serves both routes.

2. **Check the organization sync rules first.** Organization sync is how claude.ai reads your repository. It applies tighter rules than Claude Code to the repository's visibility and to plugin source types, and it refuses a plugin that has a top-level `bin/` directory.

3. **Add the repository on claude.ai.** Open **Organization settings > Plugins & skills**, add the repository, then give each plugin an availability such as **Installed by default** or **Required**. If **Policy** is its own page in your organization settings, do both tasks from **Plugins**.

4. **Register the same marketplace for Claude Code.** In managed settings, set `extraKnownMarketplaces` to register the marketplace and `enabledPlugins` to install plugins from it. Deliver the settings through server-managed settings, an MDM policy or a `managed-settings.json` file.

5. **Confirm on both surfaces.** Signed in to claude.ai as a member, open **Customize > Plugins**, or **Plugins** if the sidebar shows that, and look for the plugin. On a developer's machine, start Claude Code and run:

```
/plugin
```

The marketplace and the plugin should both be listed.